Submitting a contribution to anthropics/claude-cookbooks on GitHub, whether a new guide or a typo fix, carries a licensing consequence. The contributor thereby agrees that the work will fall under the same terms as the rest of the project. For Claude Cookbooks, as the final part of its contributing guide specifies, those terms are the MIT License.